A session created earlier in the Claude Managed Agents beta can be given a different set of tools or MCP servers without being recreated. Two conditions apply: the session's status has to be `idle`, and the new lists must be complete, since whatever is sent overwrites what was there. The operation for this is `sessions.update()`. A Python developer writes `client.beta.sessions.update(session.id, agent={...})` and places the `tools` array, the `mcp_servers` array or both inside the `agent` dictionary.